**Where `refuted`, `unconfirmed` and `confirmed` come from**

When findings extracted from clinical notes become FHIR `Condition` resources, `verificationStatus` has to show whether the note denied the finding, raised it as a possibility or affirmed it. A status of `refuted` comes from a finding marked `absent`, `unconfirmed` comes from one marked `possible`, and `confirmed` comes from one marked `present`. Those three labels make up the `presence` assertion axis of clinical-note-extract, the skill in anthropics/healthcare whose optional FHIR export performs this mapping.